An engineer maintains a product that already sends requests to several AI models. Her manager asks how long adding another might take and which jobs to hand it, so she looks for a company that has done something similar.

Base44, a platform that generates working apps from natural language, is one such case. According to Anthropic's case study, Base44 integrated Claude via API in just a few hours and immediately slotted it into its multi-model pipeline, the system that passes user requests among different AI models.

The division of work is specific. When users enter prompts, the system routes requests to Claude for three things: initial app scaffolding (the starting structure of an app), UI design and code generation. The engineer can give her manager Base44's few hours as one company's reported experience, along with that list of tasks.